**Assignment mismatch on `ListAutoPaging`**

*Out of habit I wrote `iter, err := client.Beta.Agents.Versions.ListAutoPaging(...)` and the Go build fails. If there's no error returned, how would I ever know that listing my Claude Managed Agents agent versions went wrong?*

In the Anthropic Go SDK this method has a single return value, the iterator, so drop `err` from the assignment. Any failure is reported by the iterator itself through `iter.Err()`, which you check once the `iter.Next()` loop has ended:

```go
iter := client.Beta.Agents.Versions.ListAutoPaging(ctx, agent.ID, anthropic.BetaAgentVersionListParams{})
for iter.Next() {
    fmt.Println(iter.Current().Version)
}
if err := iter.Err(); err != nil {
    panic(err)
}
```

Without that final check, your program never sees the error. This differs from `client.Beta.Agents.Update` and `client.Beta.Agents.Archive`, which both return a result together with an error.